Several listings drafted for an antiques auction site went out without their final lines on condition and provenance. The developer had a shortcut: the live text was already on screen, so the publish step copied it from there.

That text came from event deltas, the beta live-preview feature of Claude Managed Agents, and it can be shorter than the finished message because deltas might be shed under load. The guarantee is narrower than completeness. Concatenating a preview's deltas in arrival order, keyed by `(event_id, index)`, gives a prefix of `content[index].text` in the buffered event. The preview matches the beginning of the block, but it may stop early.

The fix is to reconcile. When the buffered `agent.message` arrives, the app matches it by `id`, discards the accumulated preview, and renders the message's `content`. The publish step then reads from that buffered event, which is the authoritative record.